The `cms-setup` Terraform module creates a platform's buckets for Enterprise Frontier Safeguards (EFS, beta) on Claude models on Google Cloud (Google managed). Unpack it, then check the files the way `module/cms-setup/README.md` describes:

```bash
mkdir module && tar -xf download.tar -C module
```

With your `main.tf` saved next to the `module` folder and Terraform 1.9 or later installed, apply it:

```bash
gcloud auth application-default login
terraform init
terraform plan -out=efs.plan
terraform apply efs.plan
```

The wider setup also uses `jq`, the `ant` CLI and the gcloud CLI signed in with `gcloud auth login`.